Using a long-term bearer token (an Amazon Bedrock API key for calling Claude without signing requests) can be denied by policy, though that policy leaves the generation of such tokens untouched. It is written as two Deny statements, one for the `bedrock-mantle` endpoint and one for `bedrock-runtime`, and both have the same two settings. First, `Resource` is set to `*`. Second, a condition compares the endpoint's token-type key, either `bedrock-mantle:bearerTokenType` or `bedrock:bearerTokenType`, with the value `LONG_TERM`. The operator for that comparison is `StringEquals`.